The operations lead at a freight brokerage, an Owner of its Claude Team organization, has uploaded a quoting plugin and now wants to decide who gets it in claude.ai and Cowork. The control he needs is the plugin's availability, which Team and Enterprise Owners set in four steps:

1. In **Organization settings**, go to the **Inventory** tab of **Plugins & skills**, or to the **Plugins** page if that is the layout shown.
2. Open the menu at the end of the plugin's row.
3. Select **Default access**.
4. Choose **Not available**, **Available to install**, **Installed by default**, or **Required**.

His menu might list **Available** and **Added by default**. These mean **Available to install** and **Installed by default**. The role labeled **Admin** in the members list doesn't include these settings, so a colleague with that role can't make the change for him.